Lena by Extuitive, a Claude marketplace plugin for Meta advertisers, lists these tools related to uploading ad creative:

```
create_upload_batch
complete_upload
create_upload_share_link
get_upload_share_link
get_upload_content
group_aspect_ratio_variants
```

The plugin's described features in this area are bulk upload of creative, one-time upload links for clients and production partners, and grouping multiple aspect ratios of the same creative into one ad.